A family or travel group choosing a vacation together may prefer slides to a spreadsheet. A deck with one slide for each destination, showing key stats, images, and pros and cons, gives the organizer something visual to present. If the destinations were already compared in a spreadsheet made by the Claude app, a follow-up prompt in that conversation is enough: Claude turns the spreadsheet data into a PowerPoint presentation.